A verdict of "migrate now" does not allow Claude to start work straight away under Anthropic's Claude Code Migration Kit. Each phase is kicked off by the human, so the session that assesses feasibility ends once the report and verdict are delivered, and Step 1 waits for another session. This feasibility route applies when the `migration/` directory does not exist. In that state, the `code-migration` skill directs Claude to run `prompts/00-feasibility.md`.